An online shop tags incoming product reviews by topic. The job is simple, so the developer switched reasoning off on Claude Opus 5 to save tokens. After the model ID changes to `claude-fable-5-2`, every tagging call returns a 400 error, and lowering the effort setting doesn't clear it.

The request still contains `thinking: {type: "disabled"}`. Claude Opus 5 accepts that setting when effort is `high` or lower. Claude Fable 5.2 always runs with adaptive thinking, in which the model determines when and how much to think, and it returns a 400 error for the disabled setting at any effort level.

The fix is to delete the field from the Messages API request. Token spend is then controlled through effort, the parameter that sets how deeply the model thinks. It defaults to `high` on Claude Fable 5.2, so the developer picks a lower level for tagging.